**Where do I make my edits before a no-gap MCP tunnel rollout, and is an image bump the same?**

*I'm moving our Claude Enterprise tunnel to a second Docker Compose project to avoid a gap. I figured I'd change some config and swap in the new images by hand at the same time.*

Config edits and new images take different paths. For a configuration change, edit the files in `config/` in the install's deployment directory, unless you have already done so. That edit is the first step, before you start the second project's proxy.

For new images, begin with the "Upgrade to a new release" procedure. It verifies and prepares the release and sets the images, and then it sends you to the no-gap steps. Start there instead of setting the images yourself.